`~~design` marks the Design category in the files of the marketing plugin, part of Anthropic's anthropics/knowledge-work-plugins repository on GitHub. The placeholder means whatever design tool the user connects. Two MCP servers are included for it, Canva and Figma. Adobe Creative Cloud is listed as another option, and the plugin accepts any MCP server in the Design category.